`agentType` and `isDeferred` are two additions in Claude Code 2.1.293. The first, `agentType`, was added to the `subagentStatusLine` payload so that scripts can tell custom subagent types apart. The second, `isDeferred`, was added to `$.tool.register`, which is available to mods. When it is `false`, the tool's schema is listed in the prompt from the start instead of being kept behind tool search.